Lena maintains a script that builds a timeline of changes to what Claude Code syncs for each developer. She wants to show the state before and after every change and to mark the moment a store first appeared. So far she has guessed from timestamps.

The Compliance API feed at `GET /v1/compliance/activities` gives her better markers. Two activity types, `claude_code_user_memory_updated` (a user's synced private memory) and `claude_code_user_settings_updated` (a user's synced settings), each carry a pair of optional checksum fields. `new_checksum` is the checksum of the synced memory or settings after the change. `previous_checksum` is the checksum before the change, and it is null when the store did not exist.

Lena can print both values on each timeline row, and she can flag the records with a null `previous_checksum` when she looks for a store that was new.